# Decision guide: reading the Claude for Outlook setup screen

Claude for Outlook needs a one-time approval to read your mailbox before it can use features that look beyond the open email, such as triage, search, and free/busy lookups. The wording on the screen tells you what is missing and whether your Microsoft 365 administrator can fix it.

| Message | Meaning | What to do |
|---|---|---|
| "Your admin needs to approve access" | Mailbox access is not approved yet. | Select "Copy link for your admin" and send the link. After approval, select "I've been approved". |
| "Your admin needs to grant you access" | The organization requires each person to be assigned to Claude, and you are not assigned. | Select "Copy request for your admin" and send the text. After assignment, select "I've been assigned". |
| "This Outlook client doesn't support Microsoft Graph sign-in" | This client cannot use triage, search, or free/busy lookups. Approval will not help. | Update Outlook to a current Microsoft 365 subscription version, or use Outlook on the web. |

**Can you work in the meantime?** For the first two messages, select "Continue without mailbox access" to use Claude on the open email. The other features stay off until the administrator acts. For the third, the same option keeps reading and drafting on the open email available, unless your organization requires a sensitivity label check.

**The exception.** When the third message appears on a screen titled "Can't check this email's label", the organization requires a label check that this client cannot run. That screen offers no "Continue without mailbox access", and Try again will not help. Update Outlook or switch to Outlook on the web to use Claude on that email.